The Clinical Trial Protocol Draft Generation skill for Claude is a sample skill, which means it gives users a starting point to customize for their own use cases. Before using it, read its README.md file. Before uploading it to Claude.ai, review the skill thoroughly and make edits and adjustments: individual users fit it to their own workflow, and organization owners on Team and Enterprise plans fit it to their organization's workflows.